**Credentials from the environment in MCP**

Retrieving credentials from the environment, rather than going through the OAuth-based authorization flow, is the approach that the Model Context Protocol (MCP) sets out for one particular transport. The 2026-07-28 authorization specification was written for HTTP-based transports, and it states at the SHOULD NOT level that implementations on this other transport are to stay off that flow. The transport in question is STDIO.